Six client projects, four different Claude models, and one wall calendar of guessed end dates: that is how a two-person web agency tracks when its chatbots and form parsers will need upgrades. The guesses come from social media posts.

Anthropic's model deprecations documentation replaces the guessing. It gives two things for every Claude model: the lifecycle status and the retirement commitment. The agency can check all four models in one place, at https://platform.claude.com/docs/en/about-claude/model-deprecations.

Claude Haiku 5.5 (`claude-haiku-5-5`), which runs the agency's newest form parser, shows what these facts look like. Its status is Active (latest), and its retirement is committed to come no sooner than October 7, 2027. The calendar entry for that client should read "earliest retirement" next to the date, because the commitment sets a minimum lifetime and does not announce a shutdown day.